**Running Cowork inside a virtual machine or VDI desktop**

A Windows virtual machine or VDI (virtual desktop infrastructure) environment that lacks nested virtualization is an unsupported host, and Cowork in Claude Desktop for Windows won't run there. To pin down the specific check that a machine fails, open the app's Help menu, choose Troubleshooting, then Show Logs, and review the file named `supported-features-info.json`.